**Reusing tool-result code for batch processing**

An application may share one routine for building tool results between its ordinary Claude Messages API requests and its batch processing on Claude Platform. If that routine labels results as running, completed or failed, the batch path needs different output, since no such label is allowed there, whichever of the three values it holds. The field to leave out of every `tool_result` block in a batch is `status`.